**Storage in Claude Desktop Settings**

Storage is a part of Claude Desktop's Settings, added in v3.1623.0 (2026-10-20), that shows the disk space Claude uses. It frees space by removing inactive Cowork tasks and Code sessions, and it opens from a low disk space warning or by typing `/storage` in Cowork and Code. That release did not offer it on third-party deployments, which received it in v3.6556.1 (2026-10-22) at Settings > This computer > System. There it deletes inactive chats and Cowork tasks, cleans up inactive Code sessions, and responds to `/storage` in Chat, Cowork and Code.